**Worked example: preparing one household's annual review with Zocks Advisor Intelligence**

Suppose a financial advisor has an annual review coming up with one family and uses Zocks Advisor Intelligence, a plugin from the Claude marketplace. The advisor has the Zocks MCP (Model Context Protocol) connection in place, since none of the plugin's skills will run without it. The order below is illustrative.

1. **Gauge the relationship.** The advisor begins with client-behavioral-profile, which reads one client or household in two ways. The fast temperature check shows whether the family is cooling, steady or warming. The full behavioral profile goes further and covers points such as what motivates them.

2. **Assemble the review.** Next comes household-review-pack, which prepares an annual or semi-annual review from the last 12 to 24 months. It sets the family's goals then against their goals now, and it covers what changed in their finances and their life, which decisions were taken and which commitments were made.

3. **Check the tax side.** The advisor runs tax-opportunity-scan, which draws on every analyzed meeting on record to build the household's full tax opportunity picture. It spans two horizons, and one of them lists current-year items with deadlines, such as deferral capacity or a second plan that nobody checked.

4. **Prepare a client-ready document.** Finally, client-journey builds a Client Journey dossier for the household. It includes a five-stage lifecycle timeline with the family's present position marked, and a relationship tree that extends to beneficiaries the advisor has never met.

Steps 2 and 3 look back over different periods: 12 to 24 months for the review pack, and the entire analyzed record for the tax scan.